**Getting a new access token while keeping the Linked billing connection ID**

A fresh OAuth access token for a linked customer doesn't always require unlinking. In Linked billing, which is in beta on Claude Platform, you can send the customer to approve once more, exchange the code, and receive a new token with the same connection ID as before. Save the token that comes back. This outcome applies when the existing connection has only the `billing:attribution` scope and the repeated approval is also for `billing:attribution`.